**`types`: selecting event kinds from session history**

The `types` argument narrows a listing of past events in Claude Managed Agents (beta) to the event types that you name. In the Python SDK it takes a list of event type strings and is passed to `client.beta.sessions.events.list` after the session ID. Without it, the call retrieves the session's full event history. The call below returns only `agent.tool_use` and `agent.tool_result` events.

```python
events = client.beta.sessions.events.list(
    session.id,
    types=["agent.tool_use", "agent.tool_result"],
)
```